US dollars are at present the sole currency in which a session's list-cost cap can be stated for a deployment managed by the Anthropic Terraform provider. Other codes join the closed list of accepted values only when a new currency is priced. The code follows ISO-4217 and is written in uppercase, as "USD". It cannot be left out of `max_list_cost`: `budget.limit.max_list_cost.currency` is a required field of that object in the `anthropic_beta_deployment` resource.

```terraform
currency = "USD"
```